Model selection is a latency lever on the Claude API when the current model is larger than the task needs. It is tested jointly with the effort setting: sweep the two together, running combinations of model and effort on the project's eval, the test set that checks answer quality. A faster model isn't automatically a faster task, and moving to a different model is a migration.